**`extraKnownMarketplaces` and `owner/repo#branch` in Claude Code**

`extraKnownMarketplaces` provides repository-level plugin configuration in Claude Code, Anthropic's agentic coding tool. It arrived in version 2.0.12, the release that introduced the Plugin System, and was intended for team collaboration. Version 2.0.28 later added branch and tag support for git-based plugins and marketplaces. That support uses fragment syntax, in which the branch or tag follows a `#` sign:

```
owner/repo#branch
```